**I assumed the create-plugin command loads all of plugin-dev's skills at the start. Is that how it works?**

No, it loads them by phase. In `/plugin-dev:create-plugin`, the Claude Code plugin-building workflow in Anthropic's plugin-dev plugin, Phase 2 (Component Planning) loads plugin-structure. Phase 5 (Component Implementation) loads skill-development, agent-development, hook-development, mcp-integration and plugin-settings as needed. The command-development skill is loaded in Phase 5 only for the legacy `commands/` layout, which the workflow treats as an older alternative to `skills/<name>/SKILL.md`. In Phase 6 (Validation & Quality Check), no skill is listed for loading, because the agents use skills automatically.